# Code review: deny rules in Claude Code user settings

A developer submitted this `~/.claude/settings.json`, the Claude Code user settings file, for review:

```json
{
  "permissions": {
    "deny": [
      "Write(docs/**)",
      "Read(/secrets/**)",
      "Read(/Users/alice/file)",
      "Read(.env)"
    ]
  }
}
```

**`Write(docs/**)`: change required.** Claude Code accepts this line but never matches an edit against it, because file checks consult `Edit(path)` and `Read(path)` rules. Paths other than `*` on `NotebookEdit`, legacy `MultiEdit`, `Glob` and `Grep` fail the same way. For `Write`, `NotebookEdit` and `MultiEdit`, the working form is `Edit(docs/**)`.

**`Read(/secrets/**)`: change required.** In user settings this protects `~/.claude/secrets/**` and leaves a project's `secrets` folder readable. A user-level rule that should apply inside every project needs a `//` absolute path or a `~/` home-relative path.

**`Read(/Users/alice/file)`: change required.** A lone leading slash anchors at the settings source and not at the filesystem root. Write `//Users/alice/file`.

**`Read(.env)`: valid, but narrower than intended.** A bare filename matches at any depth, which makes this the same as `Read(**/.env)`. It blocks each `.env` at or below a directory the rule anchors at, such as the current directory. On Claude Code v2.1.325 or later, each additional directory is an anchor too. A `.env` in another project, or above all those anchors, stays unblocked. Since the author wants every `.env` on the filesystem covered, use `Read(//**/.env)`.

Revised file:

```json
{
  "permissions": {
    "deny": [
      "Edit(docs/**)",
      "Read(//**/secrets/**)",
      "Read(//Users/alice/file)",
      "Read(//**/.env)"
    ]
  }
}
```

These rules apply to Claude's built-in file tools. Some Bash commands, such as a script that opens files itself, can still reach a denied file.